**Q: Total beginner here. How does a hook get the text that was sent to Claude? I'm using the Python Agent SDK.**

Handle the `UserPromptSubmit` event, which is called when a prompt is submitted. In `claude-agent-sdk`, the dictionary your callback receives for that event has the type `UserPromptSubmitHookInput`, and the submitted text is in its `prompt` field, a `str`.

This is a small type. It adds just `prompt` and `hook_event_name` (always `"UserPromptSubmit"`) to the base fields that every hook input shares, such as `session_id`, `transcript_path` and `cwd`.

```python
def prompt_preview(hook_input):
    return f"[{hook_input['session_id']}] {hook_input['prompt'][:80]}"
```

The `prompt` field is required on this type, so you can index it directly.